Priya teaches an evening finance course and wants to show students how an AI agent can produce a stock memo every week without anyone retyping the instructions. She needs an example she can read in one sitting.

One exists in Anthropic's GitHub repository anthropics/cwc-workshops. The file `research-desk/prompts/memo_task.md` is the task prompt for the scheduled weekly memo of the Research Desk, which is workshop sample code for Claude Managed Agents. The workshop builds an equity research desk that reads SEC filings.

The prompt is a template rather than a finished message. It has two placeholders, `{watchlist}` for the companies to follow and `{edgar_identity}` for the EDGAR identity. Its first line reads:

```
You are running the desk's scheduled weekly memo. Watchlist: {watchlist}.
```

Priya should tell her students that the Research Desk is sample code that is not maintained and does not accept contributions.